OpenArt is listed on the Claude Marketplace at claude.com, in the agents and products area, under the label "AI video agent | Powered by Claude". The listing sums up its job in one line: "Plan and produce ads, series and brand films, from brief to final video." The work it describes therefore starts at the planning stage, with a brief, and ends with a finished video.